A process consultant working with a furniture manufacturer needs to talk to thirty people about the same thing: how returned items move through the factory. He wonders whether he has to manage thirty separate interviews or whether they can be handled as one set.

Ontora, which gathers knowledge from employees through AI-led conversations, has a unit for this called an interview campaign. An interview campaign is a group of interviews around a shared topic. The consultant's thirty conversations about returns would form one campaign, because the topic ties them together. Through the Ontora connector in Claude, he can create and edit such a campaign, add participants, track its progress, and start, pause or resume it. He keeps in mind that, as Ontora's listing warns, starting a campaign can send invitations to the participants.